The `statement-auditor` directory under `managed-agent-cookbooks` in Anthropic's anthropics/financial-services repository is the Managed Agent cookbook for `POST /v1/agents`. It has the same source as the Cowork plugin that is also named `statement-auditor`. Like the other directories in `managed-agent-cookbooks`, it is a deploy manifest that references the canonical system prompt and skills from its matching plugin, which gives the two forms of the agent one source of truth.